**Q: If Claude Code can't find my primary model, every request in the session fails until I fix it by hand. Correct?**

That describes the older behavior. Claude Code 2.1.152 (May 27, 2026) changed it: when the primary model is not found, Claude Code switched to your configured `--fallback-model` instead of failing every request.

Two details matter. First, the switch depends on a fallback having been configured with `--fallback-model`, since that is the model Claude Code moves to. Second, the switch holds for the rest of the session, not just for the single request that hit the missing model. The trigger described in that release was the primary model not being found.